Keeping fine-grained streaming for your own tools while moving computer use to Claude Haiku 5.5 takes a change of mechanism. An integration that requested it with the `fine-grained-tool-streaming-2025-05-14` beta header cannot keep that header once `tools` holds a toolset entry like `computer_toolset_20260801`, since the combination returns a 400 error. Remove the header, then go through the user-defined tools and mark only those that need fine-grained streaming with `eager_input_streaming`:

```json
"eager_input_streaming": true
```